Usually 1 to 4 ICD-10-CM codes make up a correctly coded outpatient encounter. A draft that runs past that length is covering the problem list instead of the visit, so every condition that was not evaluated, managed or treated that day should be removed. Both the figure and the trimming rule come from the icd10-cm-skill, which Anthropic publishes as part of its Claude for Healthcare plugin.